When a slow job completes after Claude has already replied without calling a tool, the application delivers the outcome in a new `user` message on the Claude Messages API. That message carries a `tool_result` block for each earlier call that has a result ready. Until at least one is ready, the application simply waits in its own code, with no `wait` tool call pending. The next response can go either way: more tool calls, or another `end_turn`. This is how async tools resume a conversation after Claude ends its turn with calls still running.